**Session name and reply text in desktop notifications**

A desktop notification from Claude Code that names the session and quotes the opening of Claude's reply reflects a change made in version 2.1.353 on December 18, 2026. It reached most claude.ai accounts rather than all of them. Anyone who wants those details hidden can open `/config` and turn off "Show previews in local notifications".